A landscaper whose posts are lined up into early July asks for another month of content. The social-content-engine skill in Anthropic's small-business plugin tells Claude to extend the existing calendar rather than rebuild it. Claude is to open the calendar first, report what was published since the last run, what is still scheduled and where the gap starts, then propose extending from that gap and confirm the cadence. The skill's gotchas file shows this example:

```
Open the existing calendar first, then report:
  Published since last run: 6 posts (Jun 2 – Jun 24)
  Still scheduled:          4 posts (through Jul 6)
  Gap starting:             Jul 7

"I'll extend from Jul 7. Same cadence, three a week?"
```

Working this way spares the owner from approving the same dates twice and keeps already scheduled posts from being duplicated or dropped.